**Waiting for reasoning text that never comes**

Amara is building a research assistant on Claude Managed Agents (beta). She made a side panel for the agent's reasoning as it unfolds and requested both preview types in the event stream's query string:

```
?event_deltas[]=agent.message&event_deltas[]=agent.thinking
```

Answers stream in piece by piece, but the panel stays empty.

That is expected, because the previewed event's type determines which deltas follow its `event_start`. An `agent.message` preview streams `content_delta` fragments inside `event_delta` events. An `agent.thinking` preview is start-only: it signals that the agent has begun extended thinking, no `event_delta` events follow, and the buffered `agent.thinking` event with the same id concludes it. That buffered event is itself a progress signal, not a content carrier.

A "thinking…" label suits her panel. She clears it on the matching `agent.thinking`, or on `span.model_request_end` if the request ends early.